No `id`, no `version` and no `multiagent` on a run thread's `agent`: in Claude Managed Agents (beta) that combination describes an agent the dynamic workflow defined on its own. Its `name`, `description` and `system` came from the workflow, its other fields show what it runs with, and its marker is `type: "inline"`. When `agent` is instead a snapshot, the thread may be a roster agent's delegated thread or a run thread, and only `workflow_run_id` settles which. Run threads with a snapshot use an agent listed in `workflows.predefined_agents`.